**Q: I'm new to this. I spend most of my week researching individual companies, and my firm is a PitchBook client. Does the PitchBook integration for Claude have anything aimed at company research?**

It does. PitchBook Premium, the PitchBook listing in the Claude marketplace, includes these seven company-related tools among its 23:

```
pitchbook_get_company_deals
pitchbook_get_company_investors
pitchbook_get_company_financials
pitchbook_get_team_members
pitchbook_get_employee_counts
pitchbook_get_similar_companies
pitchbook_get_public_equity_data
```

The first three share the stem `pitchbook_get_company_` and are named for deals, investors and financials. The remaining four are named for team members, employee counts, similar companies and public equity data. The listing gives each tool's name without parameters or a description of its output.